Rule 5 is the tie-breaker among the five decision rules of a measured latency search on a Claude API workload, all written down once the baseline (the current setup) has run. It settles ties between configurations, each a model, effort level and thinking setting. The tied configurations stay visible, because both of the search's results list their tied set. If the user gave a latency target, the report also states for each result whether that target is met.